Forwarding values from the Model Context Protocol (MCP) `_meta` field to HTTP headers is the subject of proposal SEP-2028, while reserved `_meta` keys are the subject of SEP-1788. Both connect to the same trace context proposal: the first uses it as a foundation, and the second should gain the keys `traceparent`, `tracestate` and `baggage` upon its implementation. That shared proposal is SEP-414, dated 2025-04-25, which documents OpenTelemetry trace context propagation in MCP.